Ingrid handles software setup for a small architecture firm. A colleague wants to connect a merch design add-on to Claude, and Ingrid keeps an inventory of every tool each add-on brings, so she needs the exact names.

The Merch Maker plugin's Claude marketplace listing shows 19 tools. One is `account.profile`, and the other 18 share the `shop.` prefix:

```
account.profile
shop.browse
shop.cart
shop.choose_product
shop.collections
shop.open_link
shop.orders
shop.pick_design
shop.preview_collection
shop.products
shop.proposals
shop.propose
shop.publish_collection
shop.report_feedback
shop.round_status
shop.set_destination
shop.unpublish_collection
shop.update_cart
shop.update_collection
```

Ingrid can copy these names into her inventory as written. The listing gives the names only, without a description for each tool, so her entry for Merch Maker records 19 tools split into one `account.` tool and 18 `shop.` tools.